**Our trial run went well. What do we change so Inference hooks denials start counting?**

Change **Mode**. On the Inference hooks settings page for your Claude Enterprise organization, look under **Failure handling** and move **Mode** from **Shadow mode** to either **Allow the request** or **Block the request**. The choice saves as soon as you select it. Shadow mode is the state in which your AI security server returns verdicts but a deny blocks nothing, and both of the other options end it. Picking **Allow the request** doesn't mean denials are ignored: under either option, a deny from your server blocks the request. Verdicts take effect only while **Enforce verdicts** is on, so confirm that switch too. If it is off, your server isn't contacted at all.